A company might have a Claude Enterprise organization and a Claude Console organization linked to the same "parent org" and need to control which users are provisioned to each. In a setup like this, with more than one Claude or Console organization under one parent, administrators configuring single sign-on should consider creating a separate, unique Identity Provider group per organization. The feature to read about for this arrangement is called group mappings.